Gamma, an AI-powered presentation platform, began examining data on its initial large language models (LLMs) once it became clear that the AI generation flow was a primary driver of its business growth. These models, used before Gamma adopted Claude, performed well on simple tasks such as one-line prompts in English. They struggled with more advanced work, such as turning a long document into a presentation. User feedback on the advanced use cases was about 50% positive and 50% negative. "That's an F," co-founder Jon Noronha said in Anthropic's customer story.